**Why would a setup guide pin `undici@7` when version 8 exists?**

*A colleague's README for our Claude service says to install the older major version for proxy support. It looks stale, and I'm tempted to fix it.*

Leave the pin alone, because it's deliberate. The Anthropic TypeScript SDK makes its requests with the built-in `fetch`, and on Node.js 22 and 24 the `ProxyAgent` class from `undici` 8 doesn't work with that built-in `fetch`. `ProxyAgent` is the object that sends requests through a proxy, so the version that provides it matters.

For proxying SDK requests on Node.js, install version 7:

```bash
npm install undici@7
```

You then hand the `ProxyAgent` instance to the client as `dispatcher` inside the `fetchOptions` client option.